An organization that uses Claude for Work, the Anthropic API or another Anthropic commercial product may find that some information derived from its data can be kept for longer. Whether that can happen depends on the organization's contract with Anthropic. If the contract allows it, Anthropic may use the data for research or statistical purposes by anonymizing it, and the longer retention applies to that anonymized information.